**Q: I've been assuming `/implement-design` in the Figma plugin for Claude Code produces generic code that ignores the design system my project already has. True?**

That assumption is wrong. According to the Figma plugin's listing in the Claude plugin marketplace, `/implement-design` translates Figma frames into code using your project's design system. A Figma frame goes in, and the code that comes out is built on the design system of the project you are working in.

```
/implement-design
```

It is one of three commands the listing describes. The other two handle different jobs: `/create-design-system-rules` generates custom guidelines encoding a team's development conventions, and `/code-connect-components` establishes mappings between Figma components and codebase implementations.